To keep working in Claude after a paid plan's included limits are reached, a subscriber needs both the feature switched on and a purchased balance. Switching it on starts at Settings > Usage, with the toggle in the Usage credits section, followed by adding a payment method (if there isn't one yet) and setting spending preferences. The balance comes from the "Buy usage credits" button: pick the amount, then select "Continue." Before confirming, the buyer can see the date that purchase expires. These steps apply to Pro, Max, and Ultra plans.